**`claude_security_knowledge_document_updated`**

`claude_security_knowledge_document_updated` (object `ClaudeSecurityKnowledgeDocumentUpdated`) records that a knowledge document in a Claude Security scan project, such as its threat model, was changed. The Claude Compliance API lists it through `GET /v1/compliance/activities`. The activity carries `actor`, `memory_id` for the changed document, `scan_project_id` and `workspace_id`, and it may also include the optional `memory_version_id`. An excerpt without `actor` and most optional fields:

```json
{
  "type": "claude_security_knowledge_document_updated",
  "memory_id": "mem_...",
  "scan_project_id": "spj_...",
  "workspace_id": "wrkspc_..."
}
```